Something has to actually operate the browser or desktop that Claude is working in, and with Anthropic's beta browser and computer toolsets you are the one who brings it. That piece is called the driver. The agentic loop is a different matter: you don't have to write it, because the Python and TypeScript SDKs include a tool runner that can run the loop for you.